# Questions and answers: the Claude Code prompt input

**How do I clear a draft so that I can recall it later?**
Press `Esc` twice while the prompt holds text, outside vim mode. Claude Code clears the draft and saves it to history, and `Up` brings it back.

**Why did double `Esc` open a menu?**
The input was empty. In that state the keys open the rewind menu, where you restore or summarize code and conversation from an earlier point. In vim mode the menu opens from NORMAL mode.

**Does `Ctrl+C` clear the prompt too?**
It does when nothing is running, but a second press then exits Claude Code. If an operation is running, `Ctrl+C` interrupts it.

**Why did `Ctrl+D` delete a character?**
With text in the prompt, it removes the character after the cursor. Otherwise it is the exit key: one press shows a confirmation hint, and another within 800ms ends the session.

**Why does `Up` move the cursor when I expected history?**
Input that covers more than one visual row, whether wrapped or multiline, is traversed first. From the first or last visual row, another press navigates command history. `Ctrl+P` and `Ctrl+N` match the `Up` and `Down` arrows. While messages are queued, `Up` from the first row takes them back instead.

**Can I search earlier commands?**
`Ctrl+R` starts an interactive reverse search through command history.

**What does `Tab` do?**
While autocomplete suggestions are showing in the prompt input, it accepts the selected one. On most permission prompts, it opens a comment field on the focused **Yes** or **No** option, and pressing it again closes that field.